**Q: Our batch of long-document summaries stays well under our request-per-minute allowance, so a Claude API 429 shouldn't be possible. Right?**

It is possible, because request count is only one of three per-minute limits. The Claude API answers with HTTP 429 (`rate_limit_error`) when you go over any of these:

- RPM, requests per minute
- ITPM, input tokens per minute
- OTPM, output tokens per minute

Long documents consume input tokens quickly, so a small number of large requests can exceed ITPM while RPM is barely touched. Lengthy responses can do the same to OTPM. A 429 from one of these limits is retryable: wait the number of seconds in the `retry-after` header, then resend. A 429 can also have other causes, including your usage tier's monthly spend cap, which retries don't clear.